**Why Claude Code no longer offers to enable hot reloading**

Claude writes a mod during an interactive Claude Code session, nothing loads, and no prompt about hot reloading appears. This happens after three unanswered rounds: the question ended three times with no option picked, so hot reloading remains off. Questions that you close yourself are excluded from that count. A timeout can use up the three, because Claude Code asks through the dialog that `AskUserQuestion` uses, and so the question expires under a time you set in `askUserQuestionTimeout`.